**Q: I run a small business and I'm weighing whether Jotform App Builder fits what we do. What sorts of apps is it meant for?**

The Claude marketplace listing for Jotform App Builder, a connector for building no-code apps in Claude, names a wide spread of use cases: internal tools, team workspaces, CRM apps, event apps, school apps, customer portals, employee onboarding, event registration, booking systems, product catalogs, service directories, membership communities and business dashboards. The listing introduces most of these as "a wide range of use cases, including" the ones it names, so they are examples and not a closed set. One of its sample prompts, for instance, asks for a restaurant menu app with food categories, prices and online ordering.